**Q: I'm writing a Python wrapper class around an MCP session, and I want a method that tells me which tools the server offers. What should it look like, and what do I return?**

Call the session's built-in `list_tools()` method, then return the `tools` field of the result and not the whole result object:

```python
async def list_tools(self) -> list[types.Tool]:
    result = await self.session().list_tools()
    return result.tools
```

Here `self.session()` is how the wrapper class accesses its session, the connection to the Model Context Protocol (MCP) server that the MCP Python SDK provides. The call is awaited, and the method's return type is `list[types.Tool]`. That list holds all the tools available on the server, ready for your application to send to Claude.